**Troubleshooting a new Anthropic API key**

The problems below come up while creating a key in the Claude Console or making first requests to the Anthropic API.

**The key was created, but requests fail.** Check whether you have API credit. The Claude Console allows a key to be created when there is no credit, so getting a key doesn't show that credit is in place. Requests keep failing until you add credit, which you do on the Console's Billing page.

**The Console asks for credit although you already pay for Claude.** This can happen, and it isn't a mistake. A Claude plan and API use are billed separately, so the Console may request credit from an existing subscriber.

**A field is missing from the Create key dialog.** The dialog can show Name, Expires, Linked account and Scope, but you might not see all of them. Your organization and your role determine which fields are displayed. A colleague in a different role or organization may see a different set. Fill in the fields that you have.

**You can't find the full key anymore.** The Console reveals the complete key a single time, when it is created. If you didn't copy it then, or you copied it and have since lost it, create a new key and copy that one right away.